General support metrics make up one of two groups of success criteria for a Claude ticket router, which is a system that uses Claude to classify customer support tickets and send them to the right place. The other group covers LLM-specific measures. The general group can be useful whether or not an LLM does the routing, and it has ten members: routing accuracy, time-to-assignment, rerouting rate, first-contact resolution rate, average handling time, customer satisfaction scores, escalation rate, agent productivity, self-service deflection rate, and cost per ticket.